A Claude Code mod is a plugin with a hooks module, a JavaScript or TypeScript file whose functions Claude Code calls when events happen. Because it is a plugin, it follows plugin conventions for distribution: the author sets its version in the plugin manifest, and the people who use it install and update it through the `/plugin` commands in Claude Code.